**Q: I have results I can't fully explain and no clear idea which experiment should come next. Is Claude Science only for crunching data, or can it help me think?**

It helps with that decision too. With Claude Science, the beta research toolset in Claude for Pro, Max, Ultra, Team and Enterprise plans, you can talk through your results with Claude. Claude checks papers and scientific databases, proposes hypotheses, and designs the experiments together with you. The hypotheses are offered for you to refine, so you keep guiding the direction.

Claude can also handle reading and writing tasks: it can review the literature and draft your manuscript.